Reviewing, verifying and deciding remain a lawyer's job, while reading the documents, applying the user's playbook, finding the issues and drafting the memo are handed to the software. Under this arrangement nothing the software produces counts as a legal conclusion; each output is a cited, flagged and gated draft that awaits attorney review. This is how the README of Anthropic's Litigation Counsel Plugin, `litigation-legal` in the anthropics/claude-for-legal repository, describes the plugin's role.